**`claude_science_network_allowlist_changed`**

`claude_science_network_allowlist_changed` is an update type within a `ClaudeOrganizationSettingsUpdated` activity, which the Compliance API returns from `GET /v1/compliance/activities`. An entry of this type means that the hostnames on the organization's network allowlist for the standalone Claude Science desktop app were changed. One condition matters when reading it: the organization's allowlist applies to members while the organization manages it.